OAuth protocol errors are largely common to two features, Linked billing and signing in with Claude (a Beta Service). Sign-in requests can return the shared errors, leaving out those that concern billing. Five error codes have cases that work differently for sign-in: `access_denied` on the redirect, `invalid_scope` from the pushed authorization request (PAR) endpoint, the token endpoint or a refresh, `invalid_grant` and `invalid_client` on a refresh, and `unauthorized_client` on a code exchange or from the revocation endpoint.